A structural biologist has been pasting odd questions into Claude between experiments and picking up tips from colleagues in the hallway. She would like something organized instead, but she needs to know the size of the commitment before she blocks out time on her calendar.

Claude Academy offers AI Fluency for Scientists, a course currently in beta. It is a structured program that teaches scientists how to approach their work in an AI-fluent way. The course contains 40 lessons and takes about 3 hours in total, so she could set aside one afternoon or spread it across a week.

One limit matters if she hopes to show a credential afterward: AI Fluency for Scientists (beta) offers no completion badge. Her reason to take it would be the skills and working methods it teaches.